**The pop-up before a one-click install**

Marta, a marketing coordinator, clicks an "install" button to add a calendar helper to her AI app. A dialog appears showing a line of command text. She is used to dismissing such boxes and reaches for the confirm button.

That dialog is a safeguard in the Model Context Protocol (MCP) ecosystem. Under the MCP requirement SEP-1024, clients that offer one-click installation of local servers must show the exact command before it runs. The command starts a local MCP server, an ordinary process with her account's access to files, environment variables and the network.

A consent dialog only helps someone who knows what to look for. Marta should read the command and ask whether she knows where the server comes from, since typosquatted package names and lookalike repositories are known routes for malicious servers.